Getting a first answer out of the Windsor.ai for Local Business plugin involves some setup. The user signs in to the Windsor.ai MCP server, connects Google Business Profile locations, and links social accounts belonging to the business, among them Instagram, TikTok and the Facebook Page. In this Claude marketplace plugin, those steps are handled by the skill called `local-business-get-started`.